**Before writing a manual retry, check the category**

A refusal reaches a Claude API application despite its fallback setup, and the tempting response is to resend the request to another model right away. That is appropriate only when the refusal's category allows a retry, so the cause should be found in the response first. One likely cause is that the category belongs to a set that is never retried on the server, because it is among those excluded from server-side fallback.